The runner in an evaluation of a Claude-powered application does five jobs: it loads the input examples, runs the app against each input, grades each output, writes per-case results to disk, and prints a summary line. It can be a standalone script or a test file, whichever fits the repository. The summary line reports the headline score together with a confidence interval, which lets the developer tell signal from noise.